Stage, value and owner are the three dimensions of the pipeline report that the Windsor.ai for CRM plugin can produce in Claude. The data comes from a CRM (customer relationship management system), which may be HubSpot, Salesforce, Pipedrive, GoHighLevel, Zoho or ActiveCampaign. According to the plugin's Claude marketplace listing, the slash command for this report is `/pipeline-report`.